**If I hit my Claude Enterprise spend limit halfway through a long Claude Code task, do I lose everything?**

No. Nothing you have already produced is lost. The request that is in flight when you reach the limit completes, and only further requests are blocked. Because of that block, a multi-step task in Claude Code or Claude Cowork may pause before it finishes.

There are two ways the work becomes available again. You can pick it back up as soon as an admin raises your limit, which you can ask for by clicking "Request more usage". Otherwise you wait for limits to reset, which happens at 00:00 UTC on the 1st of the month.